A school timetable automation reuses an old helper that wraps every tool outcome in a type, an ID and some content. After the team let Claude operate their desktop timetabling app, the results for clicks and keystrokes started getting rejected.

The helper leaves out a field that the computer use toolset, `computer_toolset_20260801` on the Claude API, requires. Every `tool_result` for a member tool (an individual action such as `left_click` or `type`) must carry `"toolset_name": "computer"`. A result without the field is rejected, and so is one naming a toolset other than the one on its `tool_use` block.

```json
{
  "type": "tool_result",
  "tool_use_id": "toolu_01Ppr3sZ3TnE9m6VUu4RyH2K",
  "toolset_name": "computer",
  "content": [{ "type": "text", "text": "OK" }]
}
```

The helper can satisfy both rules by echoing each member call's own `toolset_name` on its result.